**Sending a terminal notification on worktree creation in Claude Code**

To emit a notification through `terminalSequence` when Claude Code creates a worktree, the hook type matters. A shell command hook on this event has its stdout taken as the path of the worktree, which leaves no room for a JSON object or any of its fields. An HTTP hook responds with JSON, so `terminalSequence` is available to it. The event with this split between command and HTTP hooks is `WorktreeCreate`.